**Finding out whether a support-chat prompt works**

A developer who has written a customer support prompt for Claude still has little evidence of its quality. Judging it is difficult until the prompt has been deployed in a test production setting and put through evaluations. Anthropic's car insurance example, which runs on `claude-opus-5-6`, meets this need by placing the prompt in a small working chat application. API calls go through the Anthropic Python SDK, and the chat interface is built with Streamlit.